# Design note: three inputs that Claude Code stops before acting on them

Claude Code rejects some input up front and reports the reason. Anyone who builds workflows on the CLI should know where each check sits and what it leaves undone.

**Unterminated stream-json.** In a `claude -p --input-format stream-json` run, which reads newline-terminated JSON messages from stdin, Claude Code allows up to 268,435,456 characters without a newline. Past that, it stops buffering, writes `Error: stream-json input carried over 256M characters with no newline` to stderr, and exits with code 1. One well-formed message that is larger than the budget fails in the same way, so a producer has to keep each message under it.

**Oversized review diffs.** Ultrareview, the cloud code review launched by `/code-review ultra` or `claude ultrareview`, has size limits on the diff between your branch and the base branch. Uncommitted and staged changes count toward that diff. When it's over the limits, Claude Code answers `Diff is too large for ultrareview` and never starts the cloud session. The refusal doesn't consume a free run or bill usage credits.

**Unmatched command names.** In an interactive terminal session, a `/` name that matches no command in the session runs nothing. Claude Code prints the name and, when the command menu lists a close name or alias, suggests it, as in `Unknown command: /hepl. Did you mean /help?`. This check belongs to the interactive terminal only. An Agent SDK application or the VS Code extension's chat panel sends the prompt on to Claude with a note that the command didn't run, unless it's a built-in command that can't run there.